**Tight deadline. Can we ship Claude message threads now and add the recovery code in a later sprint?**

Build recovery in the first version. Message threads, a Messages API beta, are best-effort: the API may not store a given turn, and no response tells you whether it did. You find out only when a later continue request fails with `thread_not_found`. At that point the fix is a replay, meaning a new create request with the full conversation, and that conversation has to come from your application. So your code stays the source of truth from day one. Save every message as it happens, including Claude's replies, even though you don't resend those replies on continue requests. Without that copy you have nothing to replay.